A game studio has a bug-fixing agent that used to find the source repository and crash dumps waiting in its container. After moving tool execution onto the studio's build machines, the team needs another way to get them there.

In a Claude Managed Agents `cloud` environment, Anthropic mounts `file` and `github_repository` resources into the container. A `self_hosted` environment runs on your infrastructure, so Anthropic does no such mounting and placing the content becomes your job.

The pattern has two steps. When creating the session, pass pointers to the content through session metadata:

```python
sessions.create(metadata={...})
```

The studio might record a repository location and a crash-dump path there. Its orchestrator, the code that prepares the sandbox and hands it work, then uses those pointers to clone the repository and fetch the files before dispatch, so everything is on disk when the agent's tools start running.